**Validation rules to remove from a local session import pipeline**

Strict data checks often reject valid records from the Compliance API local session list, which covers Claude Enterprise sessions on users' machines. Each rule here looks reasonable and should be replaced.

**Rule: `user.email_address` is required.** It is `null` after account deletion or when the user is no longer in an organization the key can read. Group by `user.id`, which is always set and outlives the account.

**Rule: `workspace_id` is required.** Sessions with no associated workspace carry `null`.

**Rule: `product_surface` is required and immutable.** The field holds `cowork` (Cowork in Claude Desktop), `claude_code`, `claude_science`, `claude_in_chrome` (the browser extension's built-in chat), or an `office_agents` value for the Microsoft 365 and Google add-ins. It is `null` when the product was not recorded, and it can change because it is taken from the latest activity.

**Rule: merge sessions from the same user that start close together.** One record equals one client session ID. Opening a new conversation or clearing context produces a separate, legitimate record, and a Claude Science conversation that spans some app updates yields two.

**Rule: flag Claude Science sessions the user did not open.** The app's background work, such as naming a conversation, can be listed separately, and on newer versions so can the reviewer and delegation tracks. With older versions, some of it shows up as extra messages in the main transcript.

**Rule: fail when an ID repeats across runs.** Repeats are the intended result of correct polling. Each run sets `updated_at.gte` a few minutes before the previous run's start, deduplicates sessions on `id`, re-fetches transcripts, and deduplicates messages on `id`. Removing the overlap to silence the check would silently and permanently drop any session whose final call was still indexing during the previous run.